**Q: I've heard the executive summary in the aia-generation default template is only two sentences long. Is that right?**

Yes. In the default template of the aia-generation skill, which writes AI impact assessments in the ai-governance-legal plugin (anthropics/claude-for-legal), the summary is two sentences covering what the AI does and whether it is okay to deploy. The template's own example reads: "This system uses a third-party LLM to draft initial responses to customer support tickets before human agent review. Processing is consistent with the company's AI policy; three conditions required before production deployment."

An overall risk rating follows on a four-level scale: 🟢 Low, 🟡 Medium, 🟠 High or 🔴 Very high. The default template applies only when the team has no captured house structure.